Noor writes cleanup automation for a law firm's Slack. Her job retries failed calls, and its log shows a mix of 404 and 400 responses from Remove Slack Channel in the Claude Tag beta API:

```
DELETE /v1/organizations/claude_tag/slack_channels/{id}
```

A 404 on a retry is consistent with an earlier success. The channel's identifier returns 404 as soon as the removal request returns, so a repeated removal returns 404 as well.

The 400 responses need a closer look. Removing a group direct message returns 400, and so does removing a channel that holds configuration the Claude Tag API does not manage. A removal is also refused with 400 and the code `slack_channel_enabled` while `enabled` resolves to `true` for the channel. Noor has her job log these cases for review.